**Wrong key vs. insufficient role on organization webhooks: both 403?**

Only the role problem is a `403`. In the organization webhooks beta on the Claude API, the two access failures look different:

- A kind of credential that `/v1/organizations/webhooks` doesn't accept returns a `404`.
- An account role without the permission that the request needs returns a `403`, and the error names that permission.

The accepted credentials are an Admin API key, an access token with the `org:admin` scope, and a personal or service account key scoped to the organization. An `org:admin` token scoped to a workspace other than the default one can't make these requests. Where the organization role applies, listing and getting endpoints need `developer` or `admin`, while creating, updating, deleting, and replacing a signing secret need `admin`.